**Prerequisites for Claude Code on Google Cloud (Google managed)**

Claude Code needs three things in place before it is set up with Claude Models on Google Cloud (Google managed), the service where Google operates the Claude models:

- A Google Cloud project with billing on, along with its project ID
- The gcloud CLI, Google Cloud's command-line tool
- Claude Code itself, installed

The project ID replaces the placeholders `YOUR-PROJECT-ID` and `PROJECT_ID` in setup commands such as `gcloud config set project YOUR-PROJECT-ID`.